The `compact_20260112` edit is how a Claude Messages API request opts in to threshold compaction, the beta feature that summarizes older context automatically. It goes in the `context_management.edits` list, and by default compaction then starts at 150,000 input tokens. The request also needs the beta header `compact-2026-01-12`. In Python, the argument looks like this:

```python
context_management={"edits": [{"type": "compact_20260112"}]}
```

Because the feature is opt-in on the Messages API, a request without this edit does not use threshold compaction.